# The mods API in Claude Code: extending it and driving it from tests

A Claude Code mod (v2.1.287 or later) is a plugin whose hooks respond to events. Two names recur in mod code: `on` attaches a handler to an event, and `$` is the mods API, organized into namespaces such as `$.command`.

A mod can grow that API. Inside its `register` function, it hooks `engine.create` and returns an object that contains the new namespace. The JavaScript hook below awaits `next(e)`, spreads the result, and adds `greeter`, so that `$.greeter.hello` exists:

```javascript
on('engine.create', async ($, e, next) => {
  const api = await next(e)
  return { ...api, greeter: { hello: async ({ name }) => 'Hello, ' + name } }
})
```

Automated tests use the same two names from the other side. A test file, such as `first-mod/tests/first-mod.test.ts`, imports `expect` and `test` from `'claude-code/testing'`, and each test takes the form `test('name', async ($, on) => { ... })`. Its job is to fire events that the mod's hooks handle and inspect the outcome.

Within a test, `on` can supply the answer that Claude Code would otherwise give. After `on('tool.call', () => ({ result: 'ok' }))`, no tool actually runs. Methods on `$` fire the events: `await $.tool.call({ tool: 'Read', file_path: 'README.md' })` reaches the mod's `tool.call` hook, as does `await $.tool.call({ tool: 'Bash', command: 'ls' })`.

Commands are exercised through `$.command.run`, whose reply exposes a `text` field. For a mod whose `/tally` command reports a count of tool calls, the TypeScript check after those two calls is:

```typescript
const answer = await $.command.run({ command: 'tally', args: '' })
expect(answer.text).toBe('Claude has made 2 tool calls since this mod loaded')
```